**`try`/`except Exception as exc` around each Claude tool call (Python)**

In a hand-written agentic loop for the Claude API, a `try`/`except Exception as exc` pair wraps every individual tool call. The `try` branch runs the tool and appends a `tool_result` whose content is `json.dumps(result)`. The `except` branch appends a `tool_result` whose content is `str(exc)` and sets `"is_error": True`. Here `response` comes from `client.messages.create`, and `run_tool` is the application's own function that executes a tool by name.

```python
tool_results = []
for block in response.content:
    if block.type == "tool_use":
        try:
            result = run_tool(block.name, block.input)
            tool_results.append(
                {
                    "type": "tool_result",
                    "tool_use_id": block.id,
                    "content": json.dumps(result),
                }
            )
        except Exception as exc:
            tool_results.append(
                {
                    "type": "tool_result",
                    "tool_use_id": block.id,
                    "content": str(exc),
                    "is_error": True,
                }
            )
```